**Documentation gaps step of modernize-assess**

Documentation gaps is Step 5 of the modernize-assess command in the code-modernization plugin for Claude Code. In this step Claude compares what the legacy code *does* with what its README, docs and comments *say*. The output is a list of the top 5 behaviors or subsystems that a new engineer would need to have explained. That list later appears in `ASSESSMENT.md`, the written assessment of the system, under the Documentation Gaps heading.